Connecting to scrimba.com and creating a Scrimba video explainer are the jobs of two separate components in one Claude marketplace plugin. The connection to scrimba.com belongs to the component called Scrimba Explain, while the video explainer is created by the component called `explain`. Both are included in the plugin named Explain by Scrimba.